**Do sessions started through `claude remote-control` pick up my Chrome default, or is that only for sessions I launch myself?**

They pick it up, with one exception. When you run `claude remote-control`, a session that it starts for one of your project threads follows the Claude Code global config key `claudeInChromeDefaultEnabled`. That is the same key, saved in `~/.claude.json`, that turns Chrome integration on at the start of interactive CLI sessions when it is `true`.

The exception is `bypassPermissions` mode. A project thread session started by `claude remote-control` in that mode doesn't follow the key.